**It said "this looks AI-generated." Can I trust that?**

*I judge a photography contest and asked Claude Opus 5.6 about a suspicious entry. It gave an answer that sounded plausible. Good enough to disqualify?*

No. Claude cannot determine whether an image is AI-generated, and when asked it might be incorrect. That limitation covers Claude Opus 5.6 as well as the other Claude models, whether you upload in claude.ai or send the picture through the Claude API. A real photograph could be labeled synthetic, or a synthetic one labeled real.

Do not rely on Claude to detect fake or synthetic images, however reasonable the reply reads. Leave its verdict out of the disqualification decision and establish the entry's origin some other way.